**Q: A colleague says Access Transparency only works if you bring your own encryption key to Claude. Is CMEK a prerequisite?**

No. Access Transparency, which records Anthropic personnel's human access to your covered content on the Compliance API Activity Feed, does not require customer-managed encryption keys (CMEK). The two are connected, though: attaching a customer-managed key can turn Access Transparency on.

They also meet when content is preserved for safety reasons. In rare cases Anthropic keeps specific content beyond the standard retention window, and for CMEK organizations that content is re-encrypted outside your key. This emits a separate `cmek_preserve` event on the same feed as your `anthropic_access` events. Both types carry the same fields, so one parser handles both.